A developer whose work involves a database, an API or some other service may want a coding assistant with tools made for that service. Anthropic's command-line assistant, Claude Code, can be given such specialized tools on top of the ones it comes with. The developer adds them by connecting a server that follows the open standard MCP, and the Claude Code capability that allows the connection is MCP server support.